**Q: I can build graphs by clicking around in Datadog, but how do I write the same thing as a text query for the API?**

Use Datadog's metric query syntax, which the `datadog-api` skill's endpoint reference in Anthropic's claude-tag-plugins repository gives as:

```
space_agg:metric.name{tag:val, tag2:val2} by {group}.rollup(method, interval)
```

The leading `space_agg` is the space aggregator, and it is one of `avg`, `sum`, `min`, `max` or `count`. After the colon come the metric name, tags in braces, a `by {group}` clause and a `.rollup(method, interval)` call. Arithmetic such as `a / b * 100` works as it does in the Datadog UI, and so do functions such as `rate()`, `diff()` and `ewma_10()`. A string in this syntax is what `GET /api/v1/query` expects in its `query` parameter.